An intern building a city-council minutes tracker assumes the agent can only visit the council's website, since that's the one address in the prompt. The plan is to move it off the scratch browser this afternoon.

That assumption doesn't hold for the browser toolset in Anthropic's Python and TypeScript SDKs, which is in beta. A URL policy is a check you configure for `navigate`, and the SDK runs it before passing a call to the driver that operates your browser. Without a policy, the SDK checks no URL at all.

Write the URL policy before running a driver against anything other than a throwaway browser. If a provider hosts the browser, also read the Claude Platform guidance on remote and hosted browsers. A second precaution applies at the same point: use a browser profile that isn't signed in to any account whose data or actions you wouldn't hand to Claude.